Jonas was connected to a remote build machine and tried to log in to Claude Code. No browser window appeared. He was left with a long login address that wrapped over several terminal lines, and dragging the mouse across it kept picking up stray characters.

Claude Code 2.1.10 (January 17, 2026) added a keyboard shortcut for this moment. When the browser doesn't open automatically during login, pressing `c` copies the OAuth URL, the address of the page where the login is authorized.

On 2.1.10, Jonas pressed `c` at the login screen and pasted the copied URL into a browser himself to continue. The shortcut was added specifically for the login case in which the browser fails to open automatically.